Getting a deal ready for review takes Marcus, a private equity associate, several steps. He has Claude organize the data room documents, then does everything afterwards by hand, assuming that one project means one tool.

Claude for Financial Services Skills aren't limited that way, and many workflows benefit from using several of them together. The six Skills cover comps analysis, discounted cash flow (DCF) modeling, initiating coverage research, strip profile creation, due diligence data pack creation, and earnings analysis. They are a research preview, available only to Claude for Financial Services users who join the waitlist and are granted access.

For Marcus, the due diligence data pack Skill turns data room documents into a structured Excel pack, and its outputs include normalized data for comps analysis and modeling. He can follow it by asking for a comps analysis of the target. Claude picks the relevant Skill for each request, or he can name the one he wants.